**Keeping a rule on an agent working across releases**

To keep blocking a specific agent through an upgrade of self-hosted Claude Managed Agents from 0.17.0 or earlier, a service that verifies agent tokens shouldn't rely on the old subject format. The new release formats `sub` differently, so a deny rule tied to the earlier value no longer takes effect and gives no sign of it. The claim to use is `agent_id`, combined with `iss` when your service accepts tokens from more than one issuer.